**Why the console refuses a Claude Tag gateway address**

If the console won't accept the address of the gateway you run for Claude Tag, look for a path, a port number or a trailing slash. An IP address, a private-network name, a host owned by Anthropic or a cloud token-exchange host is refused too. What passes is a public domain name served over HTTPS on the standard port, like `https://gateway.example.com`. Outbound access matters as well: fetching the signing keys used to verify Claude's identity tokens requires the gateway to reach `https://identity.anthropic.com`.